The settings parser for a newsroom's headline tester treats "5" as "anything in the 5 line" and rounds up. An editor entered "opus 5" and the tool ran Claude Opus 5.6, which spoiled a comparison between releases.

On Claude Platform, a bare major version is the name of a specific model, not a pointer to the family's newest release. The parser needs exact matches:

| Name | Model ID |
|---|---|
| opus 5 | `claude-opus-5` |
| opus 5.5 | `claude-opus-5-5` |
| opus 5.6 | `claude-opus-5-6` |
| sonnet 5 | `claude-sonnet-5` |
| sonnet 5.5 | `claude-sonnet-5-5` |
| sonnet 5.6 | `claude-sonnet-5-6` |

With this fix, "opus 5" sends `claude-opus-5` and "sonnet 5" sends `claude-sonnet-5`. An editor who wants the 5.6 releases can name them, or can drop the number: plain "opus" resolves to `claude-opus-5-6` and plain "sonnet" to `claude-sonnet-5-6`.